`claude plugin configure <plugin>`, added in Claude Code 2.1.285, shows a plugin's options and indicates which ones are unset. With `--values-stdin`, it saves new values read from stdin. The same release added the form `<server>.<key>=<value>` to `claude plugin install --config`, which lets a bundled `.mcpb` MCP server's own settings be set at install time, so the server starts without a visit to `/plugin` → Configure.

```bash
claude plugin configure <plugin>
claude plugin configure <plugin> --values-stdin
```